**A setup Job ran during my Helm install of a Claude Platform MCP tunnel. What did it do, and was my certificate generated on Anthropic's side?**

That Job is the setup component, run as the Helm pre-install hook under programmatic access. It authenticated to the Tunnels API through Workload Identity Federation, fetched the tunnel token (which authenticates cloudflared's outbound connection), generated a CA and server certificate locally, and registered the CA with Anthropic. Generation happened on your side. The component is the `setup` binary shipped inside the `mcp-proxy` image, and it also provides `renew-cert`. In Compose, the same thing appears as the `setup` service profile. In manual mode it doesn't run at all. MCP tunnels on Claude Platform are in research preview.